Order within `vault_ids` settles conflicts between vaults in a Claude Managed Agents session (beta). The parameter lists the vaults, each a collection of stored credentials, that the session may draw on. When more than one of them contains a matching credential, such as one keyed to the same `mcp_server_url`, the first vault with a match supplies it. A vault earlier in the list that has no match does not block a later one.